**Authenticating a role listing from the command line**

With a Compliance API key stored in `ANTHROPIC_COMPLIANCE_API_KEY` and an organization's UUID in `ORG_UUID`, one curl command retrieves that organization's roles. The key travels after the word `Bearer` in an `Authorization` header, alongside a version header:

```bash
curl https://api.anthropic.com/v1/compliance/organizations/$ORG_UUID/roles \
    -H 'anthropic-version: 2026-10-21' \
    -H "Authorization: Bearer $ANTHROPIC_COMPLIANCE_API_KEY"
```

What this command reaches is the List Compliance Roles endpoint of the Claude Compliance API.